**Turning off plugins kept in skills directories**

An administrator may want Claude Code to stop loading the plugins that users store in their personal `~/.claude/skills/` folder or in a project's `.claude/skills/` folder. Such skills-directory plugins are recognizable by the `.claude-plugin/plugin.json` manifest inside each plugin's folder. A single blocklist entry covers both places: adding the source object `{ "source": "skills-dir" }` to `blockedMarketplaces` in managed settings stops them from loading.